When no deny rule protects the legacy code, or a symlink's target is left uncovered, the user receives a ⚠️ and this text to put in the project's `.claude/settings.json`, merged into `permissions.deny` if that list exists:

```json
{ "permissions": { "deny": ["Edit(/legacy/**)"] } }
```

A symlinked system also gets `Edit(//<real path of the target>/**)`. Matching rules earn a ✅, with a note that a bare `Edit` deny also blocks `analysis/` and `modernized/`, where commands write. Since user settings can hold credentials, only the file and rule are reported. This is Check 7 of modernize-preflight in the code-modernization plugin, which never shows ❌ or alters any command's verdict.